**A stepper that stuck at step two of three**

A newsroom's fact-checking tool draws a stepper that advances by one each time a stage ends. One job finished with the third step never lit, and the page waited forever.

The job was a workflow run in Claude Managed Agents (beta), an execution of a program an agent wrote to run many agents. Its phases, the named stages, run one at a time in the order of the `phases` list from `workflow_run.created`, each at most once. The API doesn't guarantee that pattern, though.

Client code should cope with three cases: several phases open together, a phase missing from `phases`, and a listed phase that never starts, even when the run completes. Track open phases in a collection, give unknown ones a fallback label, and finish the page on `workflow_run.status_ended`.